A robotics lab adopts Claude Fable 5.2, a model for demanding reasoning and long-horizon agentic work, to write motion-planning code. The engineers want to know where to begin when balancing depth, waiting time and spend.

Adaptive thinking is always on in Claude Fable 5.2, so the effort parameter is the main control for thinking depth, latency and cost. The model supports all five levels (`low`, `medium`, `high`, `xhigh`, `max`) and defaults to `high`.

Begin at `high`, where most of the capability gain is already present; above it, gains are uneven and depend on the task. In a Python Messages API call that is `model="claude-fable-5-2"` with `output_config={"effort": "high"}`. Step up to `xhigh` for the hardest long-running coding and agentic work once a gain has been measured. Step down to `medium` or `low` where evals show quality holds. Claude Mythos 5.2 follows the same recommendations.